**I tweaked one of the merchant agent's skills in the anthropics/commerce-agents repo. Do I have to copy it into the Managed Agents folder before the hosted agent sees it?**

No copying is needed. The manifest that defines the hosted agent, `merchant-agent/managed-agents/merchant-agent/agent.yaml`, references the shared `../../skills/` directory, so an edit to a skill reaches the hosted agent at the next deploy. A live deploy uploads the five skills, creates the agent, and prints its id:

```bash
export ANTHROPIC_API_KEY=<API_KEY>
export MERCHANT_MCP_URL=https://<YOUR_HOST>/mcp
scripts/deploy_managed_agent.sh merchant-agent/managed-agents/merchant-agent --live
```

Keep the `--live` flag. Without it the script does a dry run, its default, and prints the `/v1/agents` request body.